**A vendor comparison with no searches behind it, from Claude Sonnet 5.5**

An analyst asks for a comparison, and Claude Sonnet 5.5 writes it from training knowledge. Where the product supplies a search tool, this system prompt paragraph addresses the behavior:

```text
Use the search tool to check specifics that may have changed since your training, such as what is allowed, required, or charged, even when you feel confident. For researched work such as a report or a comparison, gather current sources rather than writing from your training knowledge.
```

Before adding it, read the existing prompt for language that discourages tool use and take that out. Two examples are "minimize tool calls" and "only use tools when strictly necessary."